**Q: I'm about to give Claude Tag a long job from Slack. My plan was to let it work and collect everything at the very end. Anything I should add to the request?**

Yes: make getting the deliverable somewhere durable part of the definition of done, the end condition you write into the task. For long-running work in Claude Tag (Claude in Slack), have Claude save its output as it goes rather than only at the finish. It can post the file to the thread, push the branch or open the draft pull request.

```text
@Claude migrate the export config to the new schema. Push the branch and open a draft PR as you go. Done means the full test suite passes.
```